**Which of our skills does anyone trigger?**

Lucia runs developer enablement at a retail company. Her team shipped a Claude Code plugin with six skills through the company's own marketplace, and she has been asking in chat whether anybody triggers them.

An administrator who has configured an OpenTelemetry exporter can answer from the company's backend. The Claude Code event `claude_code.skill_activated` shows which skills activate and which plugin owns them. For plugin skills it carries `plugin.name` and `marketplace.name`.

Lucia's plugin runs into the default redaction. For plugins that are neither built in nor from official-tier marketplaces, which includes an organization's own marketplace, the event omits both attributes, and `skill.name` reads `custom_skill`. Setting the environment variable `OTEL_LOG_TOOL_DETAILS` to `1` on the machines that export telemetry puts the real names on the event.